**`mcpToolTimeoutSec` in Claude Desktop on 3P**

`mcpToolTimeoutSec` is a managed-configuration key of Claude Desktop on 3P (third-party deployments), available since version 1.37937.0. It is an integer from 60 to 3,600 that sets the per-call timeout for MCP (Model Context Protocol) tool calls, in seconds. Once set, it applies in Code as well as the Claude tab. Time spent on forms, file approvals and transfers counts toward it, so a value of 180 allows less time than leaving the key unset.

```json
{"mcpToolTimeoutSec": 180}
```